A medicinal chemist wants to swap one substituent on a candidate compound and finds herself describing the change in long sentences, hoping Claude reads it correctly. Drawing it is more direct, and Claude Science in Claude has a molecule sketcher for that, used on a computer.

1. Ask Claude for a molecule file of the compound.
2. Open the file and select **Edit** to draw the change.
3. Select **Done**.
4. Select **Save** to have Claude save the edit.

The sketcher starts from a molecule file, so asking for one comes first. Both final steps count: after **Done**, she still selects **Save** so that Claude stores the edited structure.